A fitness startup runs its coaching sessions inside its own app, built on Zoom's Video SDK. Its engineer, Ines, wants live media from those sessions and assumes she will set up OAuth credentials, as a friend did for a meetings project.

The Realtime Media Streams (RTMS) quickstart in the Zoom plugin for Claude describes a separate path for Video SDK. Ines goes to marketplace.zoom.us, clicks Develop → Build App, and chooses Video SDK App. She then adds two events:

- `session.rtms_started`
- `session.rtms_stopped`

Authentication is where her assumption fails. A Video SDK App authenticates with its SDK Key and SDK Secret, not with OAuth credentials. The event names differ too: they begin with `session`, whereas a General App for meetings and webinars subscribes to events such as `meeting.rtms_started` and `webinar.rtms_started`.